**Q: Writing my first MCP server. What's the minimum my tool has to send back, and what extras are allowed?**

For Model Context Protocol (MCP) version 2026-07-28, the result a server returns for `tools/call` is a `CallToolResult`, and it needs two fields. One is `resultType`, a string. The other is `content`, an array of `ContentBlock` objects that represent the unstructured result of the call.

```ts
interface CallToolResult {
  _meta?: ResultMetaObject;
  resultType: string;
  content: ContentBlock[];
  structuredContent?: unknown;
  isError?: boolean;
  [key: string]: unknown;
}
```

Everything else is optional: `_meta` (a `ResultMetaObject`), `structuredContent` for a structured result, and the boolean `isError`. The type also permits additional string keys beyond the named ones. Since `content` is required, a result that includes `structuredContent` still needs it.